**Q: I'm setting up a script to see which roles grant a connector in Claude Enterprise. What kind of key do I need to ask our admin for?**

Two credential types work for the List Connector RBAC Roles endpoint (`GET /v1/organizations/connectors/{connector_id}/rbac_roles`), part of the beta Connectors API for Claude Enterprise organizations:

- An Admin API key that has either the `read:connectors` scope or the `read:org_audit` scope.
- A Compliance Access Key that has the `read:compliance_org_data` scope.

The second option has a condition: `read:compliance_org_data` is accepted only while the Compliance API is enabled. If your script will also look up role names or role permissions, those come from other endpoints (Get RBAC Role and List RBAC Role Permissions) that need their own scopes.